**Controlling which workspaces a service account has**

When the starting point is a known service account and the question is which workspaces it has, the Claude API answers at `GET /v1/organizations/service_accounts/{service_account_id}/workspaces`, named List Workspaces For Service Account. Attaching another workspace is a `POST` to that path, named Add Workspace To Service Account. Detaching one is `DELETE /v1/organizations/service_accounts/{service_account_id}/workspaces/{workspace_id}`, named Remove Workspace From Service Account. These calls refuse Admin API keys, so the request must carry an `org:admin`-scoped OAuth access token instead.